**Q: As an organization owner, I figured I could pull up every standalone Claude Design project and see whose it is. Where's that list?**

You won't find it in standalone Claude Design or in the results of a move to Claude. In move results, work you can't open shows as "Private," and project rows don't name an owner.

"Move everything," which moves the organization's work to Claude at once, still moves private work even though you can't open it. Downloads behave differently: they don't include other people's private projects. To reach everyone, ask people in your organization to check their own projects in the standalone version before it closes on December 14, 2026.